`ToolRunnerCreateParams` describes a tool runner in the Java SDK for the Claude API, where the feature is in beta. Its builder takes the first request through `initialMessageParams(...)` and a loop bound through `maxIterations(10L)`. Tools are registered on the inner `MessageCreateParams` builder with `addTool`. Passing the result to `client.beta().messages().toolRunner(...)` produces a `BetaToolRunner`, which an enhanced `for` loop iterates as `BetaMessage` values. `getWeather` is a tool defined earlier.

```java
BetaToolRunner runner = client.beta()
    .messages()
    .toolRunner(ToolRunnerCreateParams.builder()
        .initialMessageParams(MessageCreateParams.builder()
            .model(Model.CLAUDE_OPUS_5_6)
            .maxTokens(1024)
            .addUserMessage("What's the weather in Oslo?")
            .addTool(getWeather)
            .build())
        .maxIterations(10L)
        .build());

for (BetaMessage message : runner) {
    // Read each response here.
}
```